Flashcard generation is next on the roadmap for a Node study app written in TypeScript. The company wants Claude usage billed through its AWS account and governed by its IAM roles, and the developer can't tell which npm package and class to start from.

That setup is Claude Platform on AWS: Anthropic-operated access to the Claude Developer Platform with SigV4 authentication, IAM access control and AWS Marketplace billing. Its TypeScript client ships in its own package.

```bash
npm install @anthropic-ai/aws-sdk
```

```typescript
import AnthropicAws from "@anthropic-ai/aws-sdk";

const client = new AnthropicAws();
```

The class is the package's default import, spelled `AnthropicAws`. An AWS region and a workspace ID must be available through constructor arguments or the variables `AWS_REGION` and `ANTHROPIC_AWS_WORKSPACE_ID`; there is no fallback for either. From there, `client.messages.create(...)` works as on the first-party client, with bare model IDs such as `claude-sonnet-5-6`.